**Smallest working advisor definition?**

*Terse one: do I need a description and `input_schema` like my own tools have? Are the caps mandatory?*

The Claude API advisor tool (beta) is a server-side tool, and its definition has three parts: a type, a name and the advisor model, which is the higher-intelligence model that the request's own model consults for planning.

```json
{
  "type": "advisor_20260301",
  "name": "advisor",
  "model": "claude-opus-5-6"
}
```

That definition is complete as shown. The fields `max_uses` (consultations per request), `max_tokens` (advisor output per call) and `caching` (cache control for the advisor's prompt) are optional. Note that Claude Opus 5.6 requires data retention; an organization that doesn't meet that requirement gets `400 invalid_request_error` and should name `claude-opus-5-5` instead.